Omar works at a company that distributes plugins to its developers, and his Claude Code install is several releases old. When he tries to change models, he is refused with a message containing `so organization-managed PreModelSwitch hooks could not be checked`.

Claude Code before v2.1.323 refuses a switch this way when it can't tell which PreModelSwitch hooks, the hooks that approve or deny model switches, come from the organization's managed plugins. The text in front of that phrase names what failed.

Updating Claude Code stops the refusal. It doesn't get a failed plugin's hooks running, so Omar must also fix the plugin or ask his admin. For details, he starts Claude Code from his shell in debug mode:

```bash
claude --debug
```

He then switches models and reads the debug log.